**I imported my export into Claude Desktop on my new laptop and none of my scheduled tasks ran this morning. Did the import break?**

Nothing broke. In Claude Desktop on third-party (3P), every plugin, skill, and scheduled task that comes from an export file arrives switched off, including the ones you had running before. The last screen of the import names the items that were on, so you can use that list to decide what to enable again.

Take care with the order for scheduled tasks. Switch each task off on the old laptop first, and only then turn it on for the new one. A task left enabled on both machines will run on both.